`-32602` (Invalid Params) is the generic error code that the Model Context Protocol (MCP) currently returns for a missing resource. The MCP Filesystems Working Group charter plans to define typed errors for resource operations. Its examples are not found, already exists, precondition failed and permission denied. The stated purpose is for a client to handle a failure the same way across servers. These typed errors are planned specification work for the group.